A wedding-seating planner keeps a log that labels every incoming message "from a helper" and every outgoing one "from the boss". The labels are right on the main feed and backwards in a helper's own view.

The app runs a multiagent session on Claude Managed Agents (beta), where a coordinator agent delegates to subagents and each agent has its own thread, an event stream with separate history. The events `agent.thread_message_sent` and `agent.thread_message_received` take the viewpoint of whichever thread's stream carries them, not the coordinator's.

The primary stream, meaning the session-level one, is the only place where `_sent` means the coordinator gave out a task or follow-up and `_received` means an agent passed it a report or question. The log should record which stream each event came from and read `_sent` as "this thread spoke" and `_received` as "this thread was spoken to".